# Decision guide: prices and claims in posts built from Shopify data

The social-content-engine skill, part of Anthropic's small-business plugin in the anthropics/knowledge-work-plugins repository on GitHub, sets rules for what Claude may say about price and stock in a public post. The skill's reasoning is that a wrong price is the most expensive error it can make: once a hundred people have seen the post, the owner cannot quietly correct it.

**Did the Shopify connector return a price?**
If it did, Claude copies the number from the API response exactly as returned, with no rounding, no conversion and no inferred sale price. A price that the connector did not return is not stated.

**Is the price missing?**
Claude says so and asks the owner. The last price seen in an earlier session is not an acceptable fallback, because prices change and the content calendar is long-lived.

**Should the post say "was X, now Y"?**
Two conditions must both hold: `variants[].compare_at_price` exists, and it is higher than `price`. No other field can support the claim. When either condition fails, the wording is left out.

**Should the post give a discount percentage?**
The skill tells Claude never to compute a discount percentage that Shopify did not imply.

**Should the post say "limited stock" or "almost gone"?**
Either phrase is allowed only when the Shopify inventory number, held in `variants[].inventory_quantity`, supports it. Without that support, the skill tells Claude never to write them.